**The description field in SKILL.md**

The description is the part of a Claude skill's SKILL.md file that determines when the skill activates, and Anthropic's guide to creating Skills calls it the most critical component for that reason. The guide says to write it from Claude's perspective and to balance specific capabilities, clear triggers, relevant context and boundaries. Its strong PDF example uses specific verbs (extract, create, merge), names concrete use cases (form filling, batch operations), and ends with a boundary: "Not for simple PDF viewing or basic conversions."